A game studio's hourly check of its Access Transparency events has passed for months, and a developer assumes that a change to an event from last quarter would have triggered an alert. The scheduled job does not reach that far back.

`axt-verify run`, from Anthropic's verifier for the transparency log (beta), re-reads only a 7-day window of events. It re-checks recently served events, not the whole history. Catching an older event that was removed from or rewritten on the Activity Feed takes three steps:

1. Keep the events the studio exports.
2. Re-export the older range from the Activity Feed.
3. Compare the re-export with the kept copies.

`axt-verify events FILE` proves at any later date that kept copies are still committed in the log, but it does not re-read the feed, so it cannot replace the comparison. The studio can also run `axt-verify events FILE` on the re-export itself.